While checking a forecast, a biotech analyst reads one of the prompts and sees a file location beginning with data/. He looks through his project folder for a directory of that name and cannot work out where the file lives.

In the Clinical Trial Forecast skill, which runs in Claude Science and estimates the probability that a registered clinical trial meets its goal, the file layout in a prompt can differ from the layout of the run. Two rules resolve his case. Every path in the prompts is relative to the project folder, and the step's brief (the instructions a helper agent gets for that step) gives that folder's full path. A path written data/... means the same path in the project folder, without data/. He drops the data/ prefix and looks for the rest of the path directly under the project folder.